As a recommended replacement, `claude-sonnet-5-5` takes over from five Sonnet models that Anthropic has retired on the platforms it operates, the Claude API among them. From newest retirement to oldest, they are `claude-sonnet-4-20250514` (June 15, 2026), `claude-3-7-sonnet-20250219` (February 19, 2026), `claude-3-5-sonnet-20240620` and `claude-3-5-sonnet-20241022` (both October 28, 2025), and `claude-3-sonnet-20240229` (July 21, 2025). Retired means that requests to the model fail. Partner-operated platforms, namely Amazon Bedrock and Claude Models on Google Cloud (Google managed), keep separate retirement schedules, so their dates can differ.